Shorter reasoning on the Claude API comes from lowering effort (`output_config.effort`, where the model offers it). A developer who tries switching reasoning off instead, or capping it with a budget, risks a request that fails outright: some current Claude models respond to either configuration with a 400 error. Since the outcome depends on the model, the developer should confirm what the target model accepts before editing the request setting involved, which is `thinking`.